A release engineer has one deploy that has been running far longer than she expected. She asks in her team's Slack channel where all that time went.

This is the case for the time chart, one of three fixed figures in the charts reference of Anthropic's claude-tag-oncall plugin. The time chart is for one subject that has an id and a timeline: a job, a build, a deploy, a stuck pipeline or a single slow request. It accounts for where that subject's wall-clock time went.

The answer has a set form, which is a verdict plus three kinds of chart. The verdict comes before any chart and says whether anything is actually stuck. Chart 1 is an overview of the whole window. The next charts are zooms into particular ranges. The last chart is a "where the time went" breakdown that divides the window into shares.